`connection_id`, `access_token` and `refresh_token` are the values that a Linked billing (beta) code exchange on Claude Platform can return. Keep `connection_id` with the customer's record, since your back end uses it to end the connection later. The `refresh_token` gets new access tokens and appears only if you asked for the `offline_access` scope. Both tokens belong in secret storage. None of the returned values reveals which Claude organization the customer selected when linking.